A user profile identifies one end customer of an Enterprise Frontier Safeguards (EFS) platform on Claude models on Google Cloud (Google managed). EFS is in beta. The platform is the company serving Claude, and its end customers are the customers it serves. Every end customer gets a separate profile in the platform's Anthropic organization, and the platform includes that profile's ID in each request it makes for the customer. As a result, an issue with a single end customer can be isolated from the rest.